Which group-level events will reach a single gym? A developer at a climbing gym chain asks this while writing a switch statement for one location's activity view, which uses a key restricted to that linked organization.

The Compliance API Activity Feed records some activities once for the parent organization and copies them to linked organizations. It copies these ten types and no others:

- Sign-in or sign-out: `sso_login_succeeded`, `magic_link_login_succeeded`, `social_login_succeeded`, `user_logged_out`
- Failed sign-in: `sso_login_failed`, `magic_link_login_failed`
- Security setting change: `org_sso_toggled`, `org_domain_sso_enforcement_updated`, `org_connector_domain_guard_updated`, `org_compliance_api_settings_updated`

A type outside this list, such as `trusted_device_enrolled`, gets no copy. The view also has a limit in time: the feed does no backfill of copies, so an activity from before December 2026 has no copy for the gym's key to read.